A technical writer at a design consultancy is drafting an internal guide to the connector the team uses between Claude and STAAD.Pro. He needs the exact names of the functions it makes available, spelled correctly.

The connector is the OpenSTAAD MCP Server, made by Bentley Systems Inc. and listed as a plugin in the Claude marketplace. An MCP server offers its capabilities to Claude as named tools, and this one exposes five:

```
discover_api
read_skills
list_instances
execute_code
get_status
```

All five names are lowercase, with an underscore between the two words. The writer can copy `discover_api`, `read_skills`, `list_instances`, `execute_code` and `get_status` into the guide as written. His guide should also state the server's requirement: STAAD.Pro installed locally and running.